**`helm uninstall mcp-tunnel` before a setup rerun**

`helm uninstall mcp-tunnel -n mcp-tunnel` removes a Claude Enterprise MCP tunnel's Helm release while keeping the `mcp-tunnel` Secret. Use it ahead of rerunning setup only if the history shows just a failed revision 1, then install the chart again:

```bash
helm history mcp-tunnel -n mcp-tunnel
helm uninstall mcp-tunnel -n mcp-tunnel
```

A failed upgrade is handled differently: the release stays installed and the same `helm upgrade` runs again. Another install name replaces `mcp-tunnel` where one is used. Research preview tunnels must be on release 3.0.0 or later.